**I have an Admin API key but no org:admin profile. Can I still try the organization quickstart in the Anthropic Terraform provider repo?**

Yes. The organization `quickstart` example, found at `examples/organization/quickstart/` in `anthropics/terraform-provider-anthropic`, accepts either credential: an `org:admin` profile or an Admin API key. Applying it creates a workspace with one member. Among the four organization examples, it is the only one that lists an Admin API key as an option, since the three `federated-ci` examples each call for an `org:admin` profile. Note that a second example named `quickstart` exists under `examples/managed-agents/`, and that one creates an environment and an agent instead.